**Does a replay rewrite results from async tools?**

An agent with async tools on a Claude message thread (beta) may hit `thread_not_found` on a continue request, at which point the SDK thread helper resends the entire conversation in a create request. The tool blocks in question are not rewritten. Two kinds go out just as the application first supplied them: the later block sent for such a call, and the `tool_result` block marked `status: "running"`.